**Protecting your own git config from a self-hosted runner**

A git login or credential helper kept in your global git config can disappear, with no backup, if a Claude Code self-hosted runner runs under your user. The runner wipes and rewrites that config once when it starts and once more ahead of every session; values that the `--configure-git` flag wrote are preserved. A container or a dedicated user avoids the loss, and your personal account should never be the one running it. The behavior is triggered by `--use-anthropic-git-proxy`, the flag for the Anthropic git proxy in self-hosted environments (public beta, Team and Enterprise plans).